**`url.query` on Anthropic SDK request spans**

`url.query` is a string attribute on the OpenTelemetry spans that the Anthropic SDK emits for requests. It holds the URL's query string, limited to the query parameters that the endpoint defines. When there are none, the attribute is absent. In metadata-only mode, it is absent as well whenever the query has a sensitive parameter, such as `email`.